**Diff placement in Claude Code for VS Code**

Diffs in Claude Code's VS Code extension open beside the conversation under specific conditions, as of release 2.1.334. Claude has to be alone in a window of its own, that window has to be local, and it has to be 800 px or wider. When those conditions hold, the diff takes a place next to the conversation, so it no longer hides the request.